**Q: Our firm has no AI usage policy yet. I heard the `ai-governance-legal` plugin gives you a finished one that's ready to adopt. Is that so?**

No, what you get is a first draft for attorney review, not a finished policy. The command belongs to the AI Governance Plugin in Anthropic's claude-for-legal repository:

```
/ai-governance-legal:policy-starter
```

It drafts a firm AI usage policy sourced from published model policies: ABA, state bars, ILTA, CLOC, NIST, the EU AI Act and peer policies. The draft is adapted to your practice profile, the record of your team's positions and house style that the plugin's cold-start interview writes. A lawyer then reviews, verifies and decides.